A team lead named Tomasz reviews every automation before his developers adopt it. One of them has proposed borrowing Anthropic's command for committing work and opening a pull request, and Tomasz wants to see which shell commands it lists as permitted.

The answer is at the top of `.claude/commands/commit-push-pr.md` in the anthropics/claude-code repository. Its frontmatter, the settings block that begins the file, has an `allowed-tools` field with six Bash command patterns:

```
allowed-tools: Bash(git checkout --branch:*), Bash(git add:*), Bash(git status:*), Bash(git push:*), Bash(git commit:*), Bash(gh pr create:*)
```

Five of the patterns are git commands: `git checkout --branch`, `git add`, `git status`, `git push` and `git commit`. The sixth is `gh pr create`, which the command uses to open the pull request. Every pattern has the same shape, with the command inside `Bash(...)` and `:*` at its end.